Securing a fast-moving development process without significantly slowing developers down was the goal behind four strategies at Anthropic. Security moved left into the stage where code is developed. Hard boundaries on access and identity contained the blast radius. Automated deterministic reviews were paired with agentic ones, both before and after production. Humans were placed in the loop where their involvement had the most leverage. Anthropic Deputy CISO Jason Clinton set out this list on July 21, 2026 in "How Anthropic secures its AI-native software development lifecycle."